The use-case-triage skill in Anthropic's ai-governance-legal plugin (claude-for-legal repository) checks whether the practice profile, the plugin's CLAUDE.md file, still contains `[PLACEHOLDER]`. If it does, Claude is told to say that the profile is not configured and to offer two choices. One is to configure it by running this command, described as taking 2 minutes:

```
/ai-governance-legal:cold-start-interview
```

The other is to say "provisional", which triages against generic defaults and tags every output `[PROVISIONAL — configure your profile for tailored output]`.